# A conversation about the code exchange

*Two engineers are building Linked billing, the Claude Platform beta that lets a product bill Claude API requests to a customer's Claude organization.*

**Junior:** The customer approved and the browser hit our redirect URI with a code. Can I queue the exchange for tonight's batch?

**Senior:** No. That code is dead after 5 minutes, so exchange it in the callback handler. Verify two parameters first. `state` has to equal what we stored, which tells us the same browser returned. `iss` has to be `https://identity.anthropic.com/users`, which tells us Claude sent it.

**Junior:** What if one is just missing?

**Senior:** Missing counts the same as wrong, and we stop. In Python, compare `state` with `secrets.compare_digest`, then test `iss`, then look for `error`, and post after that.

**Junior:** Post where?

**Senior:** To `https://auth.claude.com/v1/oauth/token`, using `httpx2`, which comes with the Anthropic SDK. The JSON body has these fields:

| Field | Value |
| --- | --- |
| `grant_type` | `authorization_code` |
| `code` | From the callback |
| `code_verifier` | The PKCE secret we created when the approval started |
| `redirect_uri` | The one from our pushed authorization request |
| `client_id` | Our app's client ID |
| `client_assertion_type` | `urn:ietf:params:oauth:client-assertion-type:jwt-bearer` |
| `client_assertion` | Our client assertion |

**Junior:** And what comes back?

**Senior:** A `connection_id` and an `access_token`. There's a `refresh_token` too if we asked for `offline_access`, and it gets new access tokens. Treat both tokens as secrets. The `connection_id` goes with the customer's record, because we use it to end the connection from our back end.

**Junior:** I wanted the confirmation screen to show the organization they picked.

**Senior:** The exchange response won't give you that. It doesn't say which organization was linked.